**Q: Am I right that the internal-comms newsletter is meant to be heavy on links? I'm new to these skills and thought I saw that somewhere.**

Yes, that is right. In Anthropic's anthropics/skills repository, the internal-comms skill's company newsletter guide lists "Lots of links" first among the attributes a newsletter ideally has. It describes pulling very relevant documents from Google Drive and linking to prominent Slack messages, both those in announce channels and those from executives. It adds that the newsletter can perhaps reference emails that went out company-wide. The guide ties these links to highlighting significant things that have happened in the company.